**Questions teams ask before giving each customer their own Claude credential**

*What is a per-customer credential?*
With Linked billing, a feature of Claude Platform OAuth, every customer you link brings an OAuth access token of their own. That token can charge its customer and nobody else. Claude Platform OAuth is a Beta Service, so endpoints, parameters and behavior can change, and it might not be suitable for production use.

*Who needs one?*
Teams that hand a credential to code they don't fully control, where that code calls Claude for a single customer. An agent's sandbox and a single-tenant deployment are the typical cases. If that code has a bug or leaks its token, the charges can reach only the one customer.

*All our billable calls start on our own servers. Should we still use these tokens?*
No. When your own back end sends every request that bills a customer, bill customers as your operator service account and skip the per-customer tokens.

*Can the token reach the whole Claude API?*
It works on a short list of endpoints: `/v1/messages`, `/v1/chat/completions`, `/v1/messages/count_tokens` and the Models endpoints. Anything else goes out as your operator service account, and so does any request that you pay for yourself. Requests that use billable code execution belong in that second group, because they can't bill a customer.

*Do we also have to say which customer to charge?*
Not on `/v1/messages` or `/v1/chat/completions`. There the access token by itself bills its customer, so you can leave out both the `anthropic-user-profile-id` header and `billing_policy`.